**How to act on a YELLOW result from nda-review**

YELLOW is the middle result of the nda-review skill in Anthropic's commercial-legal plugin (claude-for-legal repository), which sorts inbound NDAs into GREEN, YELLOW and RED. These steps follow the report the skill specifies.

1. **Find out why it is YELLOW.** A term may deviate from the team's playbook positions without being a categorical deal-breaker, or a term may appear that the playbook doesn't address. YELLOW is also the skill's call when attorney-reviewed NDA positions are missing, because it surfaces the NDA to a human who can decide. In that case, run `/commercial-legal:cold-start-interview --full` with commercial counsel or route the NDA for attorney review.

2. **Read the executive summary.** It consists of one-line actionable edits, such as "Strike non-solicit clause (Section 6)".

3. **Go through the flagged items.** They are listed individually so the approver can decide each one, in this format:

```markdown
**1. [Issue]** — Section [X]
   What: [one line]
   Why flagged: [one line — which playbook position this hits, or "playbook is silent on this"]
   **Legal risk:** [🔴/🟠/🟡/🟢] | **Business friction:** [🔴 Blocks deals / 🟠 Slows deals / 🟡 Confuses customers / 🟢 Invisible]
   Likely resolution: [accept / push back on X / depends on deal context]
```

4. **Weigh both ratings.** Legal risk and Business friction are separate four-level scales. The same pair is applied to critical issues in a RED report.

5. **Check the "Everything else" table.** It records the playbook checks that passed.

6. **Ask the approver.** Raise the flagged items with them, and route the NDA to signature if they're okay with it.